**Custom connector URLs for tunneled MCP servers**

A custom connector is how an MCP server behind a Claude Enterprise MCP tunnel is added to claude.ai, and every server needs one. The connector's URL is built from three parts: the route name, the tunnel domain shown on the tunnel's page, and the server's path.

```
https://docs.abc123.tunnel.anthropic.com/mcp
```

In this example, `docs` is the route name, `abc123.tunnel.anthropic.com` is the tunnel domain and `/mcp` is the path. When you add another install to an existing tunnel, skip any server whose connector already exists.